Most people want help that makes cooking easier, quicker and better, and not end-to-end automation, according to Nicole Maffeo. She and her co-founder believe augmentation and assistance are a massive near-term opportunity. Full automation remains their long-term vision: a home of specialized, distributed robotics, with robotic arms that can cook end to end. These are the views of the founders of Gambit Robotics, the maker of a Claude-powered kitchen device, as reported in Anthropic's case study.